Two colleagues at a publishing company want different things from their Claude rollout. The security engineer wants a script that can pull records of what happened, including specific conversations and uploaded material. The change-management lead only wants to know how widely staff have taken up the tool. Claude Enterprise has a separate API for each. The Compliance API gives programmatic access to activity logs, chats, files, and projects, which suits the engineer. The Analytics API provides aggregated adoption and engagement data, which suits the change-management lead. The difference lies in the level of detail: the Compliance API reaches the underlying records, whereas the Analytics API reports usage in aggregate. Both belong to the visibility and logging features of Claude Enterprise.